**Which instructions cover EFS setup, storage, keys and Safety Cases on Bedrock?**

*I've been reading Anthropic's Enterprise Frontier Safeguards pages on storage and keys, and the steps don't match my Amazon Bedrock environment. What should I be following?*

Switch to the guide that AWS publishes: https://docs.aws.amazon.com/bedrock/latest/userguide/anthropic-efs-enterprise-data-controls.html. It is the setup guide for Enterprise Frontier Safeguards (EFS) on Amazon Bedrock, and you should also rely on it for storage, keys, and Safety Cases.

The mismatch has a simple cause. Anthropic's other EFS pages describe the Claude Console, while EFS on Bedrock is accessed and configured through AWS. The Bedrock offering is also in beta, so some controls can differ, and AWS can explain how.